# How to Get a First Agent Running in the Freeform Breakout

These steps apply to the Freeform ("Build Your Own") breakout in Anthropic's `agent-sdk-workshop` repository, the exercise in which you configure your own agent in `config.py`.

**Step 1: Launch the breakout.** Change to the root of the repository and run:

```bash
./workshop breakout freeform
```

**Step 2: Read the warning.** Before you have configured anything, the runner warns you that your system prompt is empty. That message is expected, and it is your cue to go and fill in `config.py`.

**Step 3: Make the smallest working configuration.** Do not try to design the whole agent up front. Uncomment a single tool category in `config.py`. A tool category is a named group of tools, such as `knowledge` or `code`. Then write a system prompt of three sentences.

**Step 4: Run it.** Use the same command from the repo root:

```bash
./workshop breakout freeform
```

**Step 5: Add exactly one thing.** The next change should be one of these:

- one more tool category,
- one sub-agent, or
- one more paragraph of system prompt.

**Step 6: Run again, then repeat.** Each addition gets its own run before the next addition is made. A participant who wants two more tool categories and a sub-agent therefore goes through the add-and-run loop three times instead of enabling all three together.